**Testing whether a Zoom Windows app processes messages**

A single line of output can show whether an app stuck on Zoom Windows SDK authentication is handling Windows messages. The Zoom plugin in Anthropic's knowledge-work-plugins repository suggests printing this:

```cpp
std::cout << "CALLBACK FIRED! Result: " << ret << std::endl;  // Does this print?
```

Never seeing the text means, in the plugin's guidance, that Windows messages are going unprocessed. The line goes inside the authentication callback `onAuthenticationReturn(AuthResult ret)`, where `ret` holds the result code.